**Keyword Research by Markifact: An Overview**

Keyword Research by Markifact is a plugin listed in the Claude marketplace on claude.com. Its listing states its purpose in four words: "Research keywords in Claude." The work is done by Markifact's Keyword Research MCP. MCP stands for Model Context Protocol, a way of connecting Claude to outside tools and data.

According to the listing, the capabilities of the Keyword Research MCP fall into three groups.

The first group is keyword data. The MCP pulls five kinds of it: search volume, CPC (cost per click), difficulty, intent and keyword ideas. It draws them from Google Ads Keyword Planner, Microsoft Ads, Semrush, Ahrefs or DataForSEO.

The second group supplements those metrics. Markifact's MCP adds Google Trends and live search results.

The third group concerns competitors. The MCP finds the keywords that competitors rank on and the keywords that they bid on.

Taken together, the listing describes a plugin through which a person working in Claude can look up metrics for a keyword from one of five named providers, gather further keyword ideas, consult Google Trends and live search results, and see which keywords competing businesses rank and bid on.